Suppose one request builder serves both Opus 4.8 and Fable 5.1, and only the Fable 5.1 calls come back from the Claude API as 400 errors. A line worth checking is this one:

```json
{"thinking": {"type": "disabled"}}
```

Opus 4.8 and Opus 4.7 take it, but all of Fable 5/5.1/5.2 and Mythos 5/5.1/5.2 refuse it at any effort. For those models the builder should send no `thinking` param at all.